What should a program tell Claude in the moment after it hands a slow job to a worker thread? A news publisher's tooling engineer has been replying with a plain "started" message that looks like any finished answer. Async tools on the Claude Messages API give this reply its own shape, called a running result. It is a `tool_result` block that carries the call's `tool_use_id`, a short `content` string, and `"status": "running"`. For a test run, the Python loop returns:

```python
return {
    "type": "tool_result",
    "tool_use_id": tool_use_id,
    "content": f"Started the tests of {package}. They are still running.",
    "status": "running",
}
```

For the `api` package, Claude reads "Started the tests of api. They are still running." The final result follows later. This works on models that support async tools.